**"Control connector access with custom roles" (Claude changelog)**

"Control connector access with custom roles" is an entry in Anthropic's Claude changelog, filed for IT and admins on Enterprise accounts. It describes connector permissions in custom roles, which let admins decide the connectors, and the tools on each connector, that a role can use. Anthropic frames the benefit this way: "You can now roll out a connector to the team that needs it, and limit it to the tools you're comfortable with."